**Running Claude Code with no prompts while keeping some calls blocked**

You can let Claude Code act without asking and still keep particular calls forbidden. Permission rules sit above whichever permission mode is active, so `deny` rules keep blocking even in the mode that asks about nothing. That mode is `bypassPermissions`, selected for new sessions through `permissions.defaultMode`. Put it in your user settings, `~/.claude/settings.json`; project and local files stopped activating it in v2.1.257.

```json
{
  "permissions": {
    "defaultMode": "bypassPermissions"
  }
}
```